The five matter-lifecycle skills of the Litigation Counsel Plugin (`litigation-legal`, in Anthropic's claude-for-legal repository) carry a matter from opening to archive. `matter-intake` asks uniform intake questions and writes the matter file plus a row in the portfolio log. `portfolio-status` rolls up risk, deadlines and staleness across that log. `matter-briefing` gives a deep read of one matter from its file and history. `matter-update` appends a structured event and updates `last_updated` in the log. `matter-close` archives the matter and captures its outcome.